**Authentication for List Service Accounts**

List Service Accounts (`GET /v1/organizations/service_accounts`, in the beta organization API of the Claude API) requires an OAuth access token that carries the `org:admin` scope. Such a token has two possible origins: the `ant auth login` command run with that scope, or a workload identity federation (WIF) rule. Admin API keys are not accepted by this endpoint.

```bash
ant auth login --scope org:admin
```